# Building a traffic dashboard from Inference hooks frames

A chart of where requests originate is a good use of the `source` object that Inference hooks (Claude Enterprise only) include in each frame sent to your AI security server. This Python helper picks the chart's buckets:

```python
KNOWN_CLIENTS = {"mobile", "desktop", "web", "cli", "ide"}

def bucket(frame):
    application = frame["source"].get("application")
    client = frame["source"].get("client")
    if client not in KNOWN_CLIENTS:
        client = None
    return frame["type"], application, client
```

**Product.** `source.application` is an open string, commonly `claude-ai`, `claude-code`, or `cowork`. The helper passes new values through, since a server must not reject a request over one it doesn't recognize. The same tolerance is required for unfamiliar content block types.

**App kind.** An unrecognized `source.client` is treated as `null`, so it joins the unknown bucket. Scripts and scheduled runs can land there too.

**Frame type.** The bucket keeps `type` because the client value shifts meaning. In prompt frames and tool call frames, it normally points to the app behind the user's latest message. In a file frame, it points to the app that uploaded the file.

**Non-user traffic.** Chart `config-test` separately. Connection tests use it, and so do automatic circuit-breaker recovery checks. A connection test has a null `actor.id`, so its `actor.groups` is null or absent, and its client can be missing too.

**What the chart can't prove.** Both fields can depend on what an app says about itself, and Anthropic doesn't verify that. They are advisory routing metadata, suitable for counting or routing, and a security-critical decision must not rest on them alone.